A warehouse inventory bot lets staff ask about stock in plain language. After the developer connected forty internal functions, token counts rose sharply, though the staff questions stayed one sentence long.

On the Claude API, tool use adds tokens from three places:

- The `tools` parameter in requests, which holds tool names, descriptions and schemas.
- `tool_use` content blocks, which carry Claude's tool calls and appear in both requests and responses.
- `tool_result` content blocks, which return a tool's output in requests.

For this bot, forty definitions in `tools` count as input on each request that includes them. A stock query that returns a long listing adds more through its `tool_result` block. The developer can trace the increase by reviewing each of the three, starting with the length of the definitions and the size of returned results. The API also adds a tool use system prompt when `tools` is used.